A production application that must reply in one language from the first turn to the last should not depend on inference. Claude does work out a response language from the conversation when none is given, but naming the target language outright is the recommended practice for production use of the Claude API. The instruction needs a location where it holds steady over all turns, and the most dependable such location is the system prompt.